`campaign-planning`, a skill in the Kowalah plugin from the Claude marketplace, takes up the question "How do we plan a campaign that actually moves pipeline?" It covers who the campaign is for, what it says, which channels it uses, what it costs, who does what and how to know it worked. The skill is not for events; its description points to `event-programme` for those.